A failed attempt to add a service account to a workspace through the Claude API may produce one of the general HTTP errors common to all methods, or an error with its own code. That code is read from `error.details.error_code` in the response body. For the beta endpoint `POST /v1/organizations/workspaces/{workspace_id}/service_accounts`, the code paired with HTTP status 403 is `sandbox_egress_restricted`.